To let users of Claude Desktop on 3P sign in to Microsoft Foundry with their own Entra ID accounts inside the app, the administrator distributes two values through the managed configuration: the tenant ID and the client ID of the registered Entra ID application. Their keys are `inferenceFoundryTenantId` and `inferenceFoundryClientId`. Device code is the default flow. An organization that prefers the browser flow or the broker flow also sets `inferenceFoundryAuthFlow`, giving it the value `browser` or `broker` respectively.